The pairing of a Claude Opus 5.5 executor with a Claude Fable 5.1 advisor scored 90.1% on Anthropic's internal agentic-coding benchmark, at $2.92 USD per attempt. The executor is the model that does the task, here at `high` effort, and the advisor is a second model that it consults. Set against Claude Opus 5.5 alone at `medium`, its default effort, the pairing gained 3.5 points and cost about 3.5 times as much.